**Deleting environments on the Cloud environments page**

The **Cloud environments** page in claude.ai admin settings lets an Owner on a Team or Enterprise plan delete a self-hosted Claude Code environment. It has no option to delete an Anthropic-hosted cloud environment, and neither does the environment dialog. Anthropic-hosted environments can be archived instead: you archive one you created with **Archive environment**, and an Owner archives shared ones from this page.